Box office staff at a cinema chain are asking Claude about seat holds while the developer is midway through an update. The replacement proxy has logged `mcp-proxy listening`, and he needs to know at which moment staff requests start reaching the new containers.

In the no-gap Docker Compose change for an MCP tunnel in Claude Enterprise, a second Compose project (its name held in `NEW`) runs beside the first. The next command starts the new tunnel client, in the same shell and deployment directory:

```bash
docker compose -p "${NEW:?}" up -d && sleep 5 && docker compose -p "$NEW" logs tunnel-client
```

As soon as that client connects, either project can take a member's call, so live traffic can arrive before the first project is stopped. Go on to testing only if the log shows `relay authenticated` and has no `at capacity` line. If it fails either check, remove the project with `docker compose -p "${NEW:?}" down` before retrying.